A support tool for a hardware company should read the product manuals, which live under `example.com/manuals`. The developer is setting up an agent in Claude Managed Agents and plans to limit page fetching to that folder of the site.

Web domain restrictions control what the `web_fetch` tool can reach, but in Managed Agents they can't be scoped to a folder for that tool. Domains listed for `web_fetch`, whether in `allowed_domains` or `blocked_domains`, cannot include a path. This rule differs from the Messages API, so a list copied from there needs checking for paths.

The developer therefore lists the host alone, `example.com`, in `allowed_domains` on the `web_fetch` entry of the agent toolset. That limits the tool by host rather than by the `/manuals` path. Managed Agents is in beta and needs the `managed-agents-2026-04-01` header.